Switching to older reports won't get a Claude Enterprise admin this afternoon's numbers or 2025's totals. Data in those reports arrives 4 to 24 hours late, begins at 2026-01-01 and reaches back 456 days, exactly as in the beta Usage and Cost Analytics API. The legacy Enterprise reports bound by these limits all live under `/v1/organizations/analytics/`: `cost_report`, `usage_report`, `user_cost_report` and `user_usage_report`.